In "The AI investment firm", Anthropic describes AI adoption at an investment firm as "a people and process change as much as a technology change." The guide is referring to the shift in which Claude takes the first pass on routine work. One effect it names for staff is that employees can take on work they used to delegate, as well as work they never had time for.